An amateur-astronomy app plans observing nights with an agent whose effort level was tuned carefully. For eclipse week, the developer points individual runs at `claude-opus-5-6` and assumes the tuned level travels along with the rest of the agent.

It stays behind. In Claude Managed Agents (beta), a session can replace the model by passing `agent` in the `agent_with_overrides` form, and that `model` override does not inherit the agent's `effort`. Given an `effort` inside the override, the session applies it. Given none, the session runs at the default effort level of the overriding model.

The fix is to use the object form of `model` and state the level again:

```json
{
  "agent": {
    "type": "agent_with_overrides",
    "id": "agent_abc123",
    "model": { "id": "claude-opus-5-6", "effort": "<effort level>" }
  },
  "environment_id": "env_abc123"
}
```

`<effort level>` stands for the value the developer wants in this session.